**Study cards: one Claude model family per card**

These cards cover Messages API classifier refusals, the responses that end with `stop_reason` set to `refusal` because a safety check declined the request. Each back says where a family's models are listed.

**Front: Claude Haiku.**
Back: Claude Haiku 5.5 is on every platform's list.

**Front: Claude Sonnet.**
Back: Claude Sonnet 5.5 has no gaps. Claude Sonnet 5.6 has one, Amazon Bedrock. That gap does not extend to Amazon Bedrock (bedrock-runtime), which lists the model.

**Front: Claude Opus.**
Back: Every platform names Claude Opus 5.5 and Claude Opus 5. Claude Opus 5.6 has two gaps, Amazon Bedrock and Microsoft Foundry (hosted on Azure).

**Front: Claude Fable.**
Back: The full trio of Claude Fable 5.2, 5.1 and 5 appears on the Claude API, Amazon Bedrock (bedrock-runtime), Claude Platform on AWS, Claude Models on Google Cloud and Microsoft Foundry (hosted on Anthropic). Amazon Bedrock names two of them, Claude Fable 5.1 and Claude Fable 5. Microsoft Foundry (hosted on Azure) names no Claude Fable model.

**Front: Claude Mythos.**
Back: Claude Mythos 5.2, 5.1 and 5 appear together on the Claude API, on Claude Models on Google Cloud (Anthropic managed and Google managed) and on Microsoft Foundry (hosted on Anthropic). The family is entirely absent from two lists, those of Claude Platform on AWS and Microsoft Foundry (hosted on Azure).

**Front: Which models are on every card's "no gaps" side?**
Back: Four models qualify: Claude Opus 5.5, Claude Opus 5, Claude Sonnet 5.5 and Claude Haiku 5.5.